# The WebSocket protocol for actions in the Claude Agent SDK email-agent demo

The email-agent demo in Anthropic's claude-agent-sdk-demos repository has an Actions Specification (v2), written with TypeScript examples. It describes actions: specific operations that a user runs with one click in the chat interface. A template defines a pattern together with its handler function, and an instance is a template that the agent has filled with precise parameters during a conversation.

Server and client exchange four WebSocket message types to support this. Three travel from server to client (`action_templates`, `action_instances` and `action_result`), and one, `execute_action`, travels from client to server.

```typescript
// Server → client
{ type: "action_templates", templates: ActionTemplate[] }
{ type: "action_instances", actions: ActionInstance[], sessionId: string }
{ type: "action_result", instanceId: string, result: ActionResult, sessionId: string }

// Client → server
{ type: "execute_action", instanceId: string, sessionId: string }
```

Each message belongs to a different moment. The server sends `action_templates` when a client connects, so the client learns which templates are available. This is the only one of the four that has no `sessionId` field. Later, when the agent generates instances in the course of the conversation, the server delivers them in `action_instances`, as an array named `actions` alongside the session's ID.

The last two messages form a request and its outcome. To trigger an action, the client sends `execute_action` with an `instanceId` and a `sessionId`. The message has no field for a template ID or for parameters. The server reports what happened in `action_result`, which carries an `instanceId`, a `result` of type `ActionResult` and a `sessionId`.